**Worked Example: Reviewing an Online Store's GA4 Data with Google Analytics Skills – Automations.app**

Suppose an analyst at an online store is preparing a review of sales and campaign traffic in GA4 (Google Analytics 4). The analyst has added Google Analytics Skills – Automations.app to Claude from the Claude marketplace. This plugin, made by Automations.app, supplies 12 GA4 skills spanning traffic and attribution, key events, funnels, ecommerce, tagging audits, report QA (quality assurance), the Data API and BigQuery reconciliation. Three of them fit this task.

**Step 1: Plan the report request.** The data will come from the Google Analytics Data API, so the analyst starts with `ga4-data-api-report-planning`. The skill drafts a read-only report request and validates dimension/metric compatibility, aggregation, pagination and quota. Because it is meant for response QA as well as for API query specs, the analyst can return to it once a response arrives.

**Step 2: Review the sales figures.** Next comes `ga4-ecommerce-reporting`, which uses aggregate data to analyze GA4 purchases, checkout, products and revenue. A review of ecommerce KPIs (key performance indicators) is one of its three uses; reconciliation and instrumentation QA are the other two.

**Step 3: Check the campaign tags.** The analyst suspects that campaign links have been labeled in inconsistent ways and turns to `ga4-campaign-tagging-audit`. This skill audits the existing URLs and drafts a consistent UTM scheme for GA4 acquisition reporting. The result is a draft, because the skill exists for attribution hygiene and is not meant to change active links automatically.